**Listing and deleting organization plugins in Rust**

*Cleanup job: list org plugins, delete the old ones. Which methods in the Anthropic Rust SDK?*

Both live on `client.organization().plugins()`. For the listing step, call `client.organization().plugins().list(PluginListParams)`, which sends `GET /v1/organizations/plugins`; awaiting it returns `Page<Plugin>`. For the removal step, call `client.organization().plugins().delete(PluginDeleteParams)`, which sends `DELETE /v1/organizations/plugins/{plugin_id}` for the plugin named in the path.

The two calls return different types. Listing gives you `Plugin` items inside a `Page`, whereas deleting returns a `DeletedPlugin` rather than a `Plugin`, so any variable or function signature that holds the delete result should use `DeletedPlugin`.